Clicking **Link and authorize** finishes approval for Linked billing, a Claude API beta in which a customer's Claude organization pays for usage of a developer's app. The button is on the last approval screen, where the person reviews what the app can do, including its spend cap. After the click, the browser returns to the developer's app. The approval page shows no confirmation screen in between.